A data engineer at a language school keeps lesson recordings under one folder-like path in cloud storage and wants the transcripts written to a separate path beside it. He wonders how to point a transcription job at both places.

In the Zoom Scribe batch submit example from the partner-built Zoom plugin for Claude (anthropics/knowledge-work-plugins), the input object describes where the audio comes from and the output object describes where transcripts go. Input sets `"mode": "PREFIX"`, `"source": "S3"` and a `uri` pointing at an S3 prefix of audio. Output sets `"destination": "S3"`, a `uri` for a transcripts prefix, and `"layout": "PREFIX"`.

```json
"input": {
  "mode": "PREFIX",
  "source": "S3",
  "uri": "s3://example-bucket/audio/"
},
"output": {
  "destination": "S3",
  "uri": "s3://example-bucket/transcripts/",
  "layout": "PREFIX"
}
```

The bucket name is a placeholder, so he substitutes his own. The full example also gives each object an `auth` block, omitted here.